Ctrl+H is one of Claude Code's reserved shortcuts, so it cannot be assigned a new action in the keybindings file, `~/.claude/keybindings.json`. It is reserved because the combination sends the ASCII backspace byte. On Windows, the way Claude Code reads Ctrl+H is not fixed: it depends on which terminal is in use and on the `CLAUDE_CODE_BS_AS_CTRL_BACKSPACE` environment variable.